Dispatchers at a round-the-clock towing company ask Claude which trucks are free. One night the single server behind that link rebooted, and Claude couldn't reach the fleet tools until it came back.

The company uses an MCP (Model Context Protocol) tunnel in Claude Enterprise, and one tunnel can run on several clusters or hosts. Each location gets its own install of the tunnel stack, so the tunnel keeps serving when one cluster or host stops. A cluster is added with the Helm chart, and a host with Docker Compose.

Any connected tunnel client can receive a request. Each install therefore needs the same routes, and each MCP server must accept requests for sessions that started through another install. All installs together run three tunnel clients at most, one for each pod or host.